**Troubleshooting AI Fluency assignments**

These entries apply guidance from Claude Academy's Teaching AI Fluency course to problems an educator may meet when running assignments that involve student collaboration with AI.

**There is more student work than I can read.**
AI-enhanced assignments generate an increased volume of content, and the course treats this as something to manage strategically. It offers four practical strategies: use detailed rubrics, emphasize peer review, conduct lightning round conferences, and sample student work selectively.

**Students are tired of writing reflections.**
Reflection-based assignments build metacognitive awareness, a student's awareness of their own thinking, but they need variety to avoid fatigue. If every reflection takes the same form, change it. Learning journals and personal policy statements are both reflection-based, so a class that has written many journal entries could be asked for a policy statement instead.

**The assignment feels like a pile of unrelated tasks.**
Count the components. The course's "Assignment Architecture" exercise recommends 2-3 components that work together coherently, each adapted so that it feels natural within the course context. The same exercise asks that the workload stay manageable for two parties, the students and the educator, so an assignment that overloads either one should be revised.

**Students assumed only the final product would be graded.**
This points to a gap in pedagogical transparency, the principle of being clear that the AI collaboration process is assessed and not just the outputs. State plainly in the assignment that how students worked with the AI is part of the assessment.